**Where can I get Mythos 5.2, 5.1 and 5 all in one place with the summary-plus-recent-turns style of compaction?**

Three platforms list the full trio for keep-tail compaction, which condenses older turns into a summary block and keeps recent turns verbatim (Messages API beta `compact-2026-09-04`). They are the Claude API, Claude Models on Google Cloud (Google managed) and Microsoft Foundry (hosted on Anthropic).

Each Bedrock route has two of the three. Plain Amazon Bedrock lists Claude Mythos 5.1 and Claude Mythos 5, whereas Amazon Bedrock (bedrock-runtime) lists Claude Mythos 5.2 and Claude Mythos 5.1. Claude Platform on AWS and Microsoft Foundry (hosted on Azure) list no Mythos model for the feature. Claude Mythos Preview is listed on the Claude API alone.